At a regional bank's engineering group, the git server answers to `git.example.com` from outside, while machines on the office network must call it `git.internal.example`. Tomasz, the network administrator, sees his runners trying the outside name and failing to clone.

This is split-horizon DNS: Anthropic reaches the git host through an external hostname, but runners must use an internal one. Claude Code self-hosted environments, in public beta on Team and Enterprise plans, handle it with the runner flag `--git-host-rewrite <from>=<to>`, which changes the hostname before the clone.

Tomasz's server also accepts only SSH, so he needs `--git-ssh-rewrite` too. Host rewriting runs first, which means the SSH flag sees the already rewritten name and must list the internal hostname. He adds both flags to the runner command:

```
--git-host-rewrite git.example.com=git.internal.example --git-ssh-rewrite git.internal.example
```